Printing the `content` field from Claude's reply gave the maker of a stargazing alert bot a mess of brackets and braces where a sentence was expected. In a Claude Messages API response, `content` is not a string. It is an array of blocks, each with a `type`, so the text comes out by filtering on `type == "text"`. With a non-streaming cURL reply from `claude-opus-5-6` stored in `$response`, the JSON tool `jq` offers two filters:

```bash
# Only the first text block
echo "$response" | jq -r 'first(.content[] | select(.type == "text")).text'

# Every text block
echo "$response" | jq -r '.content[] | select(.type == "text") | .text'
```

The first filter stops after one text block and ignores any later ones. The second prints all of them, which suits the bot's goal of posting everything that Claude wrote about tonight's sky.